Whether a skill is user-invocable is recorded in the frontmatter at the top of its `SKILL.md` file, through the `user-invocable` field. One skill that sets this field to `false` is the one that decodes shorthand, acronyms and nicknames in the productivity plugin of Anthropic's anthropics/knowledge-work-plugins repository. Its frontmatter carries these two lines, with a `description` line between them, and they identify it as the memory-management skill:

```
name: memory-management
user-invocable: false
```